**Q: Say Claude Code is in auto mode and still checking an action, and I hit Shift+Tab to change permission modes. The check started under auto mode, so its answer still applies, right?**

Not necessarily. In auto mode, a classifier model reviews actions and returns a verdict. If you switch permission modes while that check is pending, Claude Code discards the verdict when it's one the new mode wouldn't have requested.

What follows depends on the mode you moved to. Normally you're prompted to approve the action yourself. If the new mode is `dontAsk`, the mode for locked-down CI and scripts that denies anything that would prompt, the action is auto-denied instead.